The claude-tag-oncall plugin, published in the anthropics/claude-tag-plugins GitHub repository, gives @Claude in Slack a set of oncall skills for alert triage, incident investigation, sitreps, postmortems and rotation handoff. None of its recommended tool connections is required to start. When a monitoring, paging or ticketing tool is not connected, the skills ask the people present for pastes and links. If a team's alerts already post into Slack, the plugin has Claude work directly from those posts.